**Is an Admin API key the only way to replace the IP allowlist in a Claude Console org?**

I thought so, but we'd prefer to run this from a service account.

**Answer:** A service account can work. In a Claude Console organization, the beta Replace IP Allowlist endpoint (`POST /v1/organizations/ip_allowlist`) accepts any of these credentials:

- an Admin API key
- an OAuth access token with the `org:admin` scope
- a personal key or a service account key, provided that it isn't scoped to a workspace and its linked account has the admin role

For your service account key, confirm both conditions: no workspace scope, and the admin role on the linked account. These options apply to Console only. Claude Enterprise organizations use an organization-level Admin API key with the `write:ip_allowlist` scope.